**Claude's Slack rollout works fine as is. What would make us touch the settings?**

*Q: Everything is on defaults and nobody's complaining. What situations should send me to Claude Tag settings, and with which tool?*

Four needs justify a change:

1. One Slack channel needs Claude switched on or off.
2. The channels in a workspace should all behave the same way.
3. Each channel must be approved before Claude answers in it.
4. Your Slack configuration lives in a repository.

If none of these applies, channels can keep inheriting from their workspace and your organization's Slack defaults. As for tooling, the Claude Tag API makes these changes; it's a beta for Claude Enterprise organizations only. Teams that already use Terraform should manage Claude Tag with Terraform instead.